While writing types for an admin dashboard, a tools developer at a media company stubbed the "retire identity provider" call as returning only a success flag. The Claude API sends back more than that. The beta Archive Federation Issuer endpoint, `POST /v1/organizations/federation_issuers/{federation_issuer_id}/archive`, returns a `BetaFederationIssuer` object. That object represents a registered external OIDC identity provider: it records an outside provider that the organization trusts for the RFC 7523 jwt-bearer grant. The developer can therefore replace the flag with the issuer record and show details such as `name`, `issuer_url` and `archived_at` straight from the archive response. His dashboard has to call the endpoint with an OAuth access token that has the `org:admin` scope, because Admin API keys are not accepted there.